In Claude's OpenAI SDK compatibility layer, `top_p` goes straight to the model, and two rules limit it. First, Claude 4.7 and later models and Claude Mythos Preview accept only the default, `0.99`, and return a 400 error for every other value, so the field is best omitted for them. Second, a request that sets `top_p` together with `temperature` returns a 400 error as well.